A night-shift supervisor logs a defect and has a vague memory of something similar last year. She wonders whether she has to ask for past records, and whether the check must wait until the quality owner signs off in the morning.

Neither is needed. In the `inspection-to-capa` skill of Claude for Manufacturing, the history search (step 3) runs automatically when the nonconformance report (NCR) is written, not on request, because the moment of detection is the only moment anyone is looking. It still runs at write time while the chain is paused at Gate 1 for the owner's confirmation, since the search belongs to the NCR.

The skill calls whether the earlier fix held "the highest-value single line in this chain." A recurrence after a closed CAPA (corrective action) is a materially different finding from a first occurrence, and it changes what happens next.